Finding apps and tracking them, learning what users complain about, and spotting keyword opportunities are the three tasks covered by one plugin in the Claude marketplace. The plugin handles them as analyst workflows over the AppFollow MCP (Model Context Protocol), working through an OAuth-authenticated session that belongs to the user. Its name is AppFollow AI Toolkit.